Two assistants are planned for a print shop's order desk. One only reads paper stock levels. The other starts large print runs, and the owner wants to press a confirm button before each run begins. The developer wonders whether both need the same request-and-reply code.

They don't. The Anthropic Java SDK supports two ways of executing tools, the functions that Claude can ask an application to call. The tool runner runs the tools and sends their results to Claude for you, which suits the stock reader because nothing there needs custom control.

The print-run assistant fits a hand-written loop. The application calls `client.beta().messages().create(...)`, finds each `BetaToolUseBlock` in the response, and decides in its own code when to call the tool, so the confirm step can go right there. It then sends the results and repeats while the stop reason is `BetaStopReason.TOOL_USE`.